**Isn't the tool runner all-or-nothing?**

*I assumed that once I hand my tools to the Claude SDK's tool runner, I see nothing until it finishes. And if there are controls, which request parameters turn them on?*

You see every turn. The tool runner, the beta SDK helper that automates Claude's tool-calling loop, yields the assistant message on each iteration before the tools run, and your code can intervene. Many control needs are covered that way without hand-writing the loop, including intercepting errors, modifying tool results, retrying a turn and changing parameters.

As for request parameters, there are no separate ones for these hooks. They are helper features of the SDK, so you reach them through the runner in your language.